**How to build slides from several documents with Claude for PowerPoint**

Use this approach when the material for a presentation is spread over multiple source documents, for example a research report, a data export and an internal analysis. File upload in the Claude for PowerPoint add-in suits this case.

1. **Consider what the files contain.** If any of the content is sensitive or regulated, follow your organization's data handling policies when you use it with Claude for PowerPoint.

2. **Upload the reference files.** Use the plus button in the add-in to add them. Research reports, data exports and internal analyses are all examples of files that you can supply this way.

3. **Ask for the slides you need.** A request might read, "Build a section on market size using the report and the data export." Claude pulls the relevant information out of the uploaded files and places it in properly formatted slides.

4. **Let the template guide the look.** Claude reads the deck's slide master, layouts, fonts and color scheme, and it uses them consistently in the slides that it produces.

5. **Check the branding where the template is unusual.** With a complex or heavily customized template, always compare the output against your organization's brand guidelines to confirm that they match.

Steps 1 and 5 are yours to carry out. Claude extracts and formats the material, while the data handling decision and the brand check depend on your organization's own rules.